Finding the right key page in the Claude Console depends on the key's purpose. To create a credential for managing the organization, open `platform.claude.com/keys/admin-keys`, the Admin keys page, where Console Admin API keys are made. Keys for calling Claude appear on the **API keys** page under the plain name "API key"; this type is the Developer API key.